Mei-Ling builds software for a furniture retailer's help desk and has been asked to write the prompt for an automated support assistant. Looking through a course outline, she sees that the last lesson matches her job and considers reading only that one.

The course is Anthropic's "Real world prompting", in the GitHub repository anthropics/courses, and the lesson that caught her eye is the fifth, "Customer support bot prompt walkthrough". Anthropic recommends a different route: start from the beginning with the "Prompting recap" lesson. Its reason is that each lesson builds on key concepts taught in previous ones, so the final lesson rests on what comes earlier. Mei-Ling therefore opens "Prompting recap" first and works forward through the lessons in their listed order until she reaches the customer support bot walkthrough.